Each candidate binder in the Binder Gauntlet PD-L1 sample (anthropics/life-sciences) is refolded against one target chain of 115 residues. That chain is the IgV domain of human PD-L1, running from residue 18 to residue 132 of UniProt entry Q9NZQ7. The full-length sequence is downloaded as `target/Q9NZQ7.fasta`, and the fetch script saves the shorter slice, called the design construct, to `target/construct.fasta`.